**Spend limit levels in Claude Enterprise**

Spend limits are the primary tool for controlling consumption on Claude Enterprise. Admins can set them at three levels: the organization, the group (using role-based access controls, or RBAC), and the individual user. Optional pooled budgets additionally give a group one shared monthly amount. The recommended approach starts with group-level and per-user limits. A group cap serves as the baseline, and user-level overrides handle outliers, such as a non-technical PM who needs Claude Code for a specific project.